Pushwoosh ManyMoney is a plugin in the Claude marketplace. Its job is to link an AI client with a user's Pushwoosh project. Once the two are connected, the user can plan cross-channel messaging, build it, launch it and analyze it by writing prompts in ordinary language. Cross-channel here refers to messaging across several delivery channels, and the listing names push, email, SMS and in-app among the kinds of presets it handles.